**We run Compose in dev and Kubernetes in prod. How does the gateway key get to the servers in each?**

The two installs of self-hosted Claude Managed Agents differ. In the Compose stack, you pass the variable to the server yourself.

On Kubernetes, add the key to the `cma-server-upstream` Secret, which has another name if your server values file sets `earlierNames: true`. Store it under the exact variable name that `credentials.env` gives, so `LLM_GATEWAY_KEY` for this setting:

```yaml
env: { var: LLM_GATEWAY_KEY }
```

The server chart then passes that variable to the servers. Timing matters: update the Secret before running `helm install` or `helm upgrade`, because a new server pod doesn't start while the key is missing from the Secret.